Driving a desktop app and reading or writing local files both require an MCP (Model Context Protocol) server that runs on the user's machine. For the desktop app, each action gets a dedicated tool. For filesystem access, the tool pattern is chosen according to how many actions the server exposes. The deployment recommended for both is MCPB, a local server bundled with its runtime, as set out in the decision matrix of the `build-mcp-server` skill in Anthropic's `mcp-server-dev` plugin.